**Too expensive or not good enough: what to change on Claude Platform**

Two complaints call for different fixes. If Claude's results are good but the bill is high, keep the current model and try a lower effort level, the per-request setting that trades cost against intelligence. If the results aren't good enough, check whether effort was turned down earlier and put it back. With effort untouched, the remedy is the next tier up, such as Claude Sonnet 5.5 in place of Claude Haiku 5.5, run at its default effort.